Signing in with Claude, the feature that lets people use a Claude account to sign up for or sign in to supported plugins, is in beta on five plans: Free, Pro, Max, Ultra, and Team. Its scope is limited to account creation and login only. Anthropic stated both the plan list and this limit in its Claude changelog entry dated December 16, 2026.